Admins who heard that Microsoft dropped support for an Office telemetry tool may assume that add-in telemetry is unavailable for Claude for M365 troubleshooting. The unsupported piece is the Office Telemetry Dashboard. What remains usable on Windows, once the `EnableLogging` policy is on, is the record that can list add-in CPU and runtime error events: the Office Telemetry Log, which Microsoft has kept.